Cloudy water, sick coral, noisy pumps and hundreds of fish species make the mail at an aquarium supply shop hard to predict. The developer keeps ten labeled sample tickets in the classification prompt sent to the Claude API, and most new tickets resemble none of them.

Examples are the most effective way to improve classification performance, yet highly variable requests make it hard to fit enough of them into one prompt. A vector database with similarity search addresses that gap. The developer stores a dataset of labeled examples in the database. When a ticket arrives, the code runs a similarity search on that dataset and retrieves the examples most relevant to the query. A ticket about a rattling pump is then classified alongside earlier pump tickets instead of the same fixed ten. Anthropic's classification recipe at https://platform.claude.com/cookbook/capabilities-classification-guide describes the approach in detail.